**Seeing and running what a Claude plugin added**

Every plugin added to Claude brings skills and commands, and a user needs a way to find them. In Claude Cowork, a command can be launched by typing the plugin's name and the command in the pattern `/plugin-name:command`. For browsing skills, whether in Cowork or in chat, the list opens with the "+" button or a typed "/", and a click on an entry reveals that skill's details.